**Q: App integration created in the Claude Console. What goes in my Swift code?**

The client ID. An app integration is the registration of your iOS or macOS app for App Attest, and each one has a client ID of the form `clid_...`. Find it on the integration's **Overview** tab in the Claude Console and copy it. In your app, pass it to `.appAttest(clientID:)` in the Claude for Foundation Models Swift package:

```swift
.appAttest(clientID: "clid_...")
```

Replace the placeholder with your real value. The package then attests the device and obtains Claude API access tokens automatically. It is in beta, requires the OS 27 betas, and its APIs might change during the beta.